**Ranking on the Permission policies page**

The **Permission policies** page in the Enterprise Admin Console lists the policies that give groups their own Claude Desktop 3P settings, and the order shown there is their ranking. Administrators drag policies to change that ranking. The rank comes into play when a user has several policies: most settings then come from the highest-ranked policy that sets them, or else from the organization-wide settings.